**`POST /v1/messages` with adaptive thinking: headers and body**

`https://api.anthropic.com/v1/messages` is the Claude API endpoint that receives an adaptive-thinking request over raw HTTP. Three headers go with it: `Content-Type: application/json`, `x-api-key` for authentication, and `anthropic-version: 2026-10-21`. The JSON body holds `thinking` and `output_config` as separate top-level objects, as in this cURL call to Claude Opus 5.6.

```bash
curl https://api.anthropic.com/v1/messages \
  -H "Content-Type: application/json" \
  -H "x-api-key: $ANTHROPIC_API_KEY" \
  -H "anthropic-version: 2026-10-21" \
  -d '{
    "model": "claude-opus-5-6",
    "max_tokens": 16000,
    "thinking": {"type": "adaptive", "display": "summarized"},
    "output_config": {"effort": "high"},
    "messages": [{"role": "user", "content": "What is 27 * 453?"}]
  }'
```